**What's the priority list when there's only enough money for part of a Claude API latency study?**

Set aside the reserve for the final re-run, then spend the remainder in this order, stopping where it runs out:

1. The single-request, log and count routes, with caching first.
2. The quick first pass over the model configurations (combinations of model, effort and thinking setting).
3. The first full pass over the eval for the configurations still in.
4. Their later passes.
5. Changes measured alone on the eval, ranked by expected saving.
6. Combinations, meaning sets of changes switched on together.

A budget that ends during step 4, for instance, leaves the individually measured changes and the combinations unrun.